A crop-advisory service for farmers moved to Claude Models on Google Cloud (Google managed) and brought its old request settings along. Since then, second tries after a declined question fail with a 400 error.

The carried-over settings include the `fast-mode-2026-02-01` beta. On this platform, a standard-speed request that sends that beta returns a 400 error. With client-side fallback, where SDK middleware resends a refused request to another model, the retry would send the beta again, so a standard-speed retry fails. The same warning applies to a retry you write yourself.

The fix is to stop sending `fast-mode-2026-02-01`. Fast mode doesn't need it on Claude Models on Google Cloud (Google managed). For a standard-speed retry, also set `speed` to `null` on each middleware entry, or delete `speed` in your own retry code.